Two traits separate the old generation of Claude's sandboxed code tool from the current one: what it can do, and whether a beta header accompanies it. Bash commands and file operations with no header required describe the current code execution tool types, `code_execution_20250825` or later. Python alone, sent along with the beta header `code-execution-2025-05-22`, describes the legacy tool type, which is `code_execution_20250522`.